Saving a Claude Managed Agents (beta) session file to disk requires its file ID. Place that ID in the path of the files endpoint, add the `/content` suffix, and tell cURL where to write the result with `-o`:

```bash
curl "https://api.anthropic.com/v1/files/$FILE_ID/content" \
  -H "x-api-key: $ANTHROPIC_API_KEY" \
  -H "anthropic-version: 2026-10-21" \
  -o downloaded_file.txt
```

No beta header appears in this documented GET request; the API key and version are its only headers. The `managed-agents-2026-04-01` beta header does appear on the related request that lists a session's files, `GET /v1/files?scope_id=$SESSION_ID`.